While scripting the setup for a ferry reservation backend, a developer writes the lead agent first and then stalls: the list of helpers it may call needs identifiers that don't exist yet.

Reverse the order. In Claude Managed Agents (beta), a lead's roster is the `predefined_agents` list inside its `multiagent` config. Specialists go in as plain agent IDs, which come back from `client.beta.agents.create`, so they must be created before the lead. The lead refers to itself with the object `{"type": "self"}`, which sits in the same list beside the IDs. With the Python SDK, which adds the `managed-agents-2026-04-01` beta header automatically:

```python
reviewer = client.beta.agents.create(name="Concurrency reviewer", model="claude-sonnet-5-6")
test_writer = client.beta.agents.create(name="Test writer", model="claude-sonnet-5-6")

lead = client.beta.agents.create(
    name="Engineering lead",
    model="claude-opus-5-6",
    multiagent={"type": "multiagent_20261001",
                "subagents": {"type": "enabled",
                              "predefined_agents": [reviewer.id, test_writer.id, {"type": "self"}],
                              "inline_agents": {"type": "disabled"}},
                "workflows": {"type": "enabled", "predefined_agents": [reviewer.id],
                              "inline_agents": {"type": "disabled"}}},
)
```

Descriptions, prompts and tools are omitted here for brevity.